An appliance maker already has a legacy zero data retention (Legacy ZDR) arrangement with Anthropic. The developer of its repair-manual agent can point the agent server straight at Anthropic or at a relay service that another team maintains, and asks what changes.

With self-hosted Claude Managed Agents using the Claude API as its inference provider, the Legacy ZDR arrangement covers the server's Claude API calls in the same way as other Messages API calls. One exception needs checking: some models have their own data retention requirement, which applies wherever they're offered.

The relay is a model gateway, and in that case the terms depend on the provider that the gateway sends the calls to. If it forwards them to Amazon Bedrock, for example, the company's agreement with that cloud provider applies. She needs to ask the other team where the calls end up.